**Completing a response that stopped with `max_tokens`**

The `max_tokens` stop reason on the Claude Messages API means the response hit the request's `max_tokens` limit. To finish it, collect the text so far and resend three messages: the original prompt, the collected text as an assistant message, and a user request to continue. Repeat until the stop reason changes or the attempts run out. Requests that enable Resumable Messages (beta) can lose text this way and should resume the turn through that feature. This example uses the Anthropic Python SDK.

```python
def get_complete_response(client, prompt, max_attempts=3):
    messages = [{"role": "user", "content": prompt}]
    full_response = ""

    for _ in range(max_attempts):
        response = client.messages.create(
            model="claude-opus-5-6", messages=messages, max_tokens=4096
        )

        full_response += next(
            (block.text for block in response.content if block.type == "text"), ""
        )

        if response.stop_reason != "max_tokens":
            break

        messages = [
            {"role": "user", "content": prompt},
            {"role": "assistant", "content": full_response},
            {"role": "user", "content": "Please continue from where you left off."},
        ]

    return full_response
```